**How does Anthropic find out my Inference hooks server is healthy again after the breaker cuts it off? Do I need a health check route?**

The check goes to your normal endpoint. Three minutes after the circuit breaker trips, Anthropic starts probing your AI security server with the synthetic prompt that the **Test connection** button sends, at most about once per minute. You can recognize it by `source.application`, which is `config-test`. It is signed the same way as every other request and holds no user content.

Verify it and return a verdict as you normally would. A server built only for file checks must answer this prompt too. Inference hooks are limited to Claude Enterprise organizations.